**Q: Can I separate what Claude in Slack spends on scheduled work from what it spends in direct messages?**

Yes. Claude in Slack is called Claude Tag, and its usage can be filtered by spend category. On the Claude API's beta endpoint `GET /v1/organizations/analytics/cost`, the `claude_tag_categories[]` filter accepts `dm`, `engaged`, `monitoring`, `proactive` and `scheduled`. Usage with no category never matches the filter, so it will not show up in the filtered results.

This request selects two categories and breaks cost out for each one:

```
GET /v1/organizations/analytics/cost?starting_at=2026-03-01T00:00:00Z&claude_tag_categories[]=dm&claude_tag_categories[]=scheduled&group_by[]=claude_tag_category
```